**A colleague pasted an Anthropic service account address into our chat and said to give it access to our Cloud KMS key for Claude. Should I use it?**

Don't take the address from chat. For Claude's customer-managed encryption keys (CMEK) with Google Cloud KMS, access goes to exactly one Anthropic service account:

```text
anthropic-cmek-client-us@gcp-anthropic-cmek-clients.iam.gserviceaccount.com
```

Use only this address, and never one sent by email or chat. In the Google Cloud console, it goes in the **New principals** field of the key's **Grant access** dialog. With the gcloud CLI, it's passed in the `--member` flag with a `serviceAccount:` prefix:

```text
--member="serviceAccount:anthropic-cmek-client-us@gcp-anthropic-cmek-clients.iam.gserviceaccount.com"
```